`!mute` is a Claude Tag command that quiets Claude in a single thread of a Slack group DM, which is a direct message among several people. It is sent inside a thread that started with an `@Claude` mention:

```text
@Claude !mute
```

The command covers one thread at a time, so it isn't the way to quiet Claude across the whole group DM.